Questions keep landing in Ahmed's inbox: which saved command does what, and how should the date be written? He administers an MCP server whose prompts, the saved messages it offers, his colleagues run from Claude Code. He considers writing a cheat sheet.

Claude Code already has a spot for that text. Typing `/` opens a list of commands, and each MCP prompt's description appears next to the prompt there. In the MCP Python SDK, the description comes from the function's docstring, the text in triple quotes:

```python
@mcp.prompt()
def summarize_shift(day: str) -> str:
    """Summarize the support shift. Give the day as a date like 2027-03-01."""
    return f"Summarize the support shift on {day}."
```

Whatever Ahmed writes in that docstring is what colleagues read at the moment they choose a prompt.